# Timeline: Cases Cited in the infringement-triage Skill

The `infringement-triage` skill of the ip-legal plugin (`anthropics/claude-for-legal`) ties several of its flags to particular decisions. These are listed by year, with the use the skill makes of each.

**2000.** *Wal-Mart Stores, Inc. v. Samara Bros., Inc.*, 529 U.S. 205, is cited for the rule that product configuration trade dress requires secondary meaning.

**2001.** *TrafFix Devices, Inc. v. Marketing Displays, Inc.*, 532 U.S. 23, supports the requirement that such trade dress be non-functional. Both cases matter in design patent disputes, where the ornamental-shape facts are usually also a trade dress question under Lanham Act §43(a) (15 U.S.C. §1125(a)). The skill flags trade dress as a parallel track because the evidence overlaps although the tests differ.

**2016.** *Samsung Electronics Co. v. Apple Inc.*, 580 U.S. 53, accompanies the design patent damages flag. Under 35 U.S.C. §289, damages are the infringer's total profits on the "article of manufacture," which may be the entire product or a component. The analysis is distinct from the reasonable-royalty or lost-profits measures for utility patents, and Claude is told not to compute it because it is specialist work.

**2019.** *Fourth Estate Public Benefit Corp. v. Wall-Street.com, LLC*, 586 U.S. 296, established that copyright registration means actually issued, not just applied for. It bears on 17 U.S.C. § 411, which makes registration or preregistration a precondition to filing an infringement action in US federal court.

**2021.** *Google LLC v. Oracle America, Inc.*, 593 U.S. 1, is one of two recent fair-use touchstones the skill names.

**2023.** *Andy Warhol Found. for the Visual Arts, Inc. v. Goldsmith*, 598 U.S. 508, is the other. According to the skill, it narrowed the scope of transformative use and is still being applied by lower courts, so transformativeness calls for careful flagging.